**Q: Could someone show me a complete model preferences example for MCP sampling? I want something Sonnet-like and quick.**

This object does that for Model Context Protocol (MCP) Sampling, the feature in which a server requests a completion through the client:

```json
{
  "hints": [
    { "name": "claude-3-sonnet" },
    { "name": "claude" }
  ],
  "costPriority": 0.3,
  "speedPriority": 0.8,
  "intelligencePriority": 0.5
}
```

The first hint prefers Sonnet-class models, and the second falls back to any Claude model. The priorities run from 0 to 1: 0.8 marks speed as very important, 0.3 marks cost as less important, and 0.5 states moderate capability needs. The client weighs these preferences and chooses from the models available to it. Sampling is deprecated as of protocol version `2026-07-28`, so new implementations SHOULD NOT adopt it.